**Neutralizing imitation markup in Claude Code memory**

Memory text can contain characters that are invisible, or tags written to look like the markup Claude Code itself uses. Version 2.1.284 of Claude Code neutralizes both before Claude receives them. The content treated this way is the `MEMORY.md` file together with recalled memory notes, and the changelog lists the change as an improvement to auto-memory loading.